Claude in Chrome left beta and became generally available, Anthropic announced in its product changelog. The product, which puts Claude in a side panel of the browser, was opened to every paid Claude plan with that release. The announcement described it as "out of beta and available on every paid plan," so the change in status applied across the paid plans.